**Q: Model upgrade time: prompts tuned for our old Claude model need retuning for a newer one. I assume it's the ordinary hill-climbing loop with the model name swapped?**

The loop is the same, but a migration adds something to consider. Hill-climbing means running a fixed eval, reading failures, making a change and running again. When the purpose is moving to a newer Claude model and tuning prompts for it, each proposed change should account for that model's breaking changes and its behavioral shifts. Read the migration guidance for the model you are moving to alongside the `/claude-api hillclimb` flow, so that the edits you try are informed by what differs in the new model. The usual prerequisites still hold, including a runnable eval script and a baseline number.